**Q: Can't find an org ID field anywhere in the Claude Tag API requests. Missing something?**

Nothing is missing, because there is no such field. No request in the Claude Tag API (beta, Claude Enterprise organizations only) names an organization. The Enterprise Admin API key settles the question: every request acts on the organization that the key belongs to.

This comes with a requirement on the key itself. It must belong to your Claude Enterprise organization as a whole. If a call seems to be touching the wrong organization's Claude Tag setup, check which key the client is sending, since no parameter in the request selects the organization.
</detail_free_marker>